**I assumed every cloud exposes Claude's languages the same way**

*I've shipped on the Claude API for a while, and a client now wants a German deployment on Microsoft Foundry. I figured multilingual coverage is identical everywhere, Managed Agents included.*

The model coverage matches, but the listed APIs differ. On Microsoft Foundry, multilingual support is available for all Claude models through the Messages API, where it is always on. Managed Agents isn't listed for Foundry. The same holds for Amazon Bedrock, Amazon Bedrock (bedrock-runtime) and Claude Models on Google Cloud (Google managed).

If the German deployment uses the Messages API, Foundry has you covered. If it depends on Managed Agents, the platforms that list multilingual support there are the Claude API, Claude Platform on AWS and Claude Models on Google Cloud (Anthropic managed).